**Change request: expose the identity provider to Claude through the Helm-deployed MCP tunnel**

**Purpose.** Members of our Claude Enterprise organization can't sign in to a tunneled MCP server, because its OAuth authorization server is private. Both available methods, Tunnel OAuth configuration (URLs held in a connector setting) and split metadata (one hostname for browsers, a tunnel hostname for Claude), depend on a tunnel route to that server. This request adds the route. No connector is needed for it.

**Change.** In the chart values, on each cluster that runs the stack:

```yaml
gateway:
  config:
    routes:
      docs: http://docs-mcp.example.corp:8080
      auth: https://sso.example.corp:8443
```

The location is the same for Helm, Argo CD and `kubectl apply`. Any cluster on Argo CD has automated sync turned off while the steps run.

**Risks.**

1. The route opens each path on its host and port to Claude and to any process that can reach the proxy. An address that serves only the OAuth endpoints replaces the one above if the identity team can supply it.
2. The chart's egress policy is on, so the top-level `networkPolicy.egress.mcpServers` needs the authorization server. Our list is empty, and a first entry ends the default rule that allows all pods in the release's namespace. The other servers go in with it.
3. If the server's address falls outside the allowed ranges, by default the RFC 1918 private ranges, `upstream.allowed_ips` gets the narrowest covering range plus the other servers' ranges, since the list replaces the default.

**Check before applying.** Confirm the type of the proxy's server certificate. A wildcard, such as the one from the setup component, covers the new hostname. Any other kind is renewed first with one that does.

**Follow-up.** We complete one method only. Tunnel OAuth configuration means a new connector, and connected members must connect again. Split metadata changes the `issuer` for each application that validates it, and members might need to connect again.